API version `2026-10-21` of the Claude API rejects `temperature`, `top_p` and `top_k` on every model, with no exceptions. The earlier version, `2023-06-01`, did not drop these sampling parameters, and under it each model determines whether they are accepted. The `anthropic` Python SDK 1.x sends `2023-06-01` and 2.x sends `2026-10-21`. The absence of the three arguments from the 1.x method signatures is thus an SDK change, separate from what the API allows.